**Aren't failed label reads just random glitches? Allowing them in our Inference hooks rule seems harmless.**

They can be triggered on purpose. In the file checks beta of Inference hooks for Claude Enterprise, two values of `sensitivity_labels.type` mean you got no Microsoft Purview label result. `unreadable` says the file can hold a label but none could be read, and a person can cause it, for example by encrypting the file. `not_checked` says the read was skipped or didn't finish, and a file can be built to make the read fail. If your AI security server allows either answer, a labeled file has a way past your rule. Denying has a cost too, since `unreadable` covers unlabeled old Office files and `not_checked` sometimes hits harmless files.